Usage telemetry, error reports, release-note fetches and registry fetches are nonessential Claude Code traffic to `api.anthropic.com`. In a third-party (3P) Claude Desktop deployment, setting `disableNonessentialTelemetry` to `true` suppresses it. From v2.9939.2, dated 2026-09-24, Cowork and Code sessions also sent none of this traffic when their gateway was configured with `inferenceGatewayAuthScheme: "x-api-key"`.